**Q: Does Anthropic's Enterprise Search plugin handle "Where's the doc for..." the same way as "What's our policy on..."?**

They get different orders, with the top two sources swapped. For document queries ("Where's the doc for..."), the plugin's source-management skill ranks cloud storage first as the primary document storage, then wiki/knowledge base, email, chat and task tracker. For factual or policy queries ("What's our policy on..."), wiki/knowledge base leads as the official documentation, followed by cloud storage (policy docs, handbooks), email (policy announcements) and chat (policy discussions). The policy list has four entries, while the document list has five. Both orders are for weighting results, not for skipping sources.